# A conversation about firewalls and Claude Managed Agents

*A network engineer and an application developer discuss running an agent's tools on their own machines. Claude Managed Agents is in beta.*

**Network engineer:** If we host the sandbox ourselves, what becomes my job?

**Developer:** Securing it. In a cloud environment Anthropic does that. With a self-hosted sandbox, isolation and hardening fall to us, and your firewall has to supply the limits that `limited` networking gives a cloud environment.

**Network engineer:** Then my egress rules cover everything the agent touches.

**Developer:** They miss two things. The first is the web tools, web search and web fetch. Those run on Anthropic's servers, so we restrict them through their domain lists. The second is MCP servers. Your firewall doesn't limit the ones the agent declares, so we review those, plus any that our application sets for a session.

**Network engineer:** How does a cloud environment treat MCP servers?

**Developer:** Managed Agents connects to them from Anthropic's servers. That is why the `limited` environment setting `allow_mcp_servers` opens no host to code in the sandbox. Java calls it `allowMcpServers`, PHP `allowMCPServers`, C# `AllowMcpServers` and Go `AllowMCPServers`. It is off by default, and off is the recommended value.

**Network engineer:** Do we give up any feature by self-hosting?

**Developer:** Environment variable credentials. They aren't available with self-hosted sandboxes.

**Network engineer:** Does self-hosting shorten how long session history is kept?

**Developer:** No. Neither option changes how long Managed Agents keeps session history, and neither changes its compliance coverage. Cloud is the recommended choice unless the tools must run on infrastructure we control.